**Before loading schema-shaped batch output into a table**

A data analysis job may ask Claude for responses that follow a schema and then insert each one into a database. With structured outputs in a Message Batch, a rare result can miss the schema even though the request went through and a message came back. Models later than Claude 5.5 can signal this through a stop reason. The job should therefore look at the stop reason on every result whose type is `succeeded` before inserting the content.